Claude Opus 5.6 was tested on a credit committee review, which an unnamed customer quoted on Anthropic's AI agents solutions page offered as an example of a long, multi-step task. In one of the customer's eval tasks, the model began from a one-line prompt and read a loan's full amendment chain, including an amendment filed only as an exhibit. The customer said Opus 5.6 caught disagreements between the company's filings and the credit agreement that Opus 5.5 missed.